**Two Transcripts compared: a direct Messages API call and a Managed Agents session**

A Safety Case in Enterprise Frontier Safeguards (beta) asks your team to investigate a set of messages, and a Transcript is the readable JSON copy of one of them. The `object_key` values in the Safety Case file locate the Transcripts in your Case bucket. What a reviewer finds inside depends on where the message originated.

| Field | Direct Messages API call | Claude Managed Agents session |
| --- | --- | --- |
| `request.model` | Part of the request, in Messages API format | `claude-managed-agents` |
| `request.metadata.user_id` | The `user_id` that you sent in `metadata` | The session's ID, `sesn_...` |
| `request.messages` | The prompt | Placeholder text |
| `response` | Claude's response, though it can be `null` | `null` |

The right-hand column has two consequences. The `user_id` there identifies a session and isn't your own user ID, so it doesn't belong in a lookup against your user table. The placeholder wording can also change, so code shouldn't parse it.

Several fields serve for attribution in any Transcript. `organization_uuid` names the sending organization. `workspace_uuid` names the workspace by its UUID, which differs from the `wrkspc_` ID, and it holds `null` when the message names no workspace. The remaining fields are `id` (the message ID), `request_time` (when Anthropic recorded the message), `source` (where the message came from) and `schema_version`.

Even the left-hand column is an edited copy. Anthropic strips thinking blocks and redacts MCP server tokens, and an attached image or document can be replaced by a placeholder. A reviewer who sees no thinking blocks therefore learns nothing about whether the original response contained any.